**`sandbox.excludedCommands`: when project and local entries are ignored**

`sandbox.excludedCommands`, a Claude Code sandbox setting, changed in version 2.1.282 on September 24, 2026. Its entries from project settings and local settings were ignored in either of two cases. The first was when managed settings or `--settings` set `allowUnsandboxedCommands: false`. The second was when managed settings set `allowManagedDomainsOnly: true`.